An independent valuation consultant adds Anthropic's finance plugins to Claude without trouble. Her friend, a controller whose company is on a Claude Team plan, follows the same clicks and finds one option missing.

Both are trying to add the Financial Services plugin marketplace, the source of Anthropic's financial services plugins. The consultant's route works like this:

1. Open Claude and go to Customize > Plugins > Add > Add marketplace.
2. Select Browse Anthropic sources.
3. Select Add next to Financial Services, then select Done.

The controller can't follow those steps because Browse Anthropic sources does not appear on a Team or Enterprise plan. On those plans, an admin adds Financial Services for the whole organization from Organization settings > Plugins & skills, so he needs to ask his admin. Once the marketplace is added, its plugins are available to add.